After twenty years running restaurant kitchens, Colette worries that admitting Claude drafted her new staff handbook will make it look as if she only pressed a button. In reality she rewrote half of it.

An AI diligence statement, an open account of AI's role in the work plus the author's commitment to the result, has a place for exactly that. Its "what you changed" element notes where the author applied their own expertise to revise, add to, or override AI-generated content. Professional judgment is most visible in this part of the statement.

Colette can cover all three kinds of change. She revised the opening checklist to match her kitchen's layout, added a section on handling the Saturday rush from her own experience, and overrode the suggested shift pattern with the one her team already uses. Listing these shows readers where her expertise shaped the handbook.